The maintainer of a crossword-hint bot prints a raw response from `claude-opus-5-6` and suspects a bug. One block looks hollow, and the output token count seems too high for so short a hint.

Both are expected in the Claude Messages API. When a request doesn't ask for a summary of the thinking, the `thinking` field of the `thinking` block comes back as an empty string. The thinking is billed as output all the same. A multiple-choice request on this model returned this content and counted 31 output tokens for a single letter:

```json
[
  {"type": "thinking", "thinking": "", "signature": "EosnCkYICxIMMb3LzNrMu..."},
  {"type": "text", "text": "C"}
]
```

An empty field therefore doesn't mean the thinking was free, and `usage.output_tokens` reflects it. To spend fewer tokens on hints, the maintainer can set a lower effort level.